**Q: I've picked out a handful of buyers in Grasp and now I'd love to actually reach someone there. Can the Claude plugin get me names, emails, that kind of thing?**

The Grasp plugin in the Claude marketplace includes a skill for this, called `finding-contacts`. It is used when the user explicitly asks for person-level outreach contacts for a selected set of Grasp companies or buyers. Two conditions are built into that description: you make the request explicitly, and it concerns companies or buyers you have selected. Your handful of buyers fits the second condition. The kinds of contact detail named for the skill include work emails, phone numbers, person LinkedIn profiles, and contacts in roles such as CEO, CFO, founder or owner.